The technical lead of an online shop must keep stock counts in step with a supplier. One colleague wants the supplier to notify the shop whenever something changes. Another wants the shop to ask the supplier for news on a schedule. The first approach is called webhooks and the second is polling.

Anthropic's guide "How to integrate APIs seamlessly" (October 27, 2025) does not name one winner. It says the choice between webhooks and polling depends on three factors: latency requirements, data volume, and infrastructure constraints.

The lead therefore settles three questions before choosing. How quickly must a stock change appear in the shop? How much data moves between the two systems? What can the shop's infrastructure support? The guide also lists a prompt she could put to Claude: "Compare webhook vs polling for real-time inventory updates".